**Meeting minutes: model tiers for the translation assistant**

*Background.* The assistant holds long editing sessions and relies on keep-tail compaction, a Messages API beta (`compact-2026-09-04`) that summarizes early turns and resends recent ones verbatim. The product will run on Microsoft Foundry, and the hosting is undecided.

*Item 1: hosting.* Priya reported that the two Foundry hostings list different models for the feature. Foundry hosted on Anthropic has 17, identical to Claude Models on Google Cloud (Google managed). Foundry hosted on Azure has seven: Claude Opus 5.5, Opus 5, Opus 4.8, Sonnet 5.6, Sonnet 5.5, Sonnet 5 and Haiku 5.5.

*Item 2: main tier.* Marek proposed Opus 5.6. It is unlisted on Azure-hosted Foundry and on plain Amazon Bedrock, the same two gaps that Opus 4.6 has. Opus 4.7 has one gap, Azure-hosted Foundry. The Opus versions listed on every platform with the feature are 5.5, 5 and 4.8. Agreed: Opus 5.5 until hosting is fixed.

*Item 3: second tier.* The group wants a Haiku model. Only Claude Haiku 5.5 is listed for keep-tail compaction, and it appears on both Foundry hostings, the Claude API, Google Cloud (Google managed), Claude Platform on AWS, Amazon Bedrock and bedrock-runtime. Agreed without discussion.

*Item 4: Mythos trial.* Azure hosting lists no Mythos model. Anthropic hosting lists Claude Mythos 5.2, 5.1 and 5, as do Google Cloud (Google managed) and the Claude API. Amazon's routes are partial: 5.1 and 5 on plain Bedrock, 5.2 and 5.1 on bedrock-runtime. Claude Mythos Preview is listed on the Claude API alone, so it is excluded from a Foundry trial.

*Action.* Priya to compare hostings, noting that Opus 5.6 or any Mythos model with this feature requires Anthropic hosting.